The next 2 weeks is the default window for building or reviewing upcoming catalysts with the equity-research plugin in Anthropic's anthropics/financial-services repository. That default applies only when the user names no timeframe, since a supplied one takes its place. The rule is written to Claude in two short sentences:

```markdown
If a timeframe is provided, use it. Otherwise default to the next 2 weeks.
```

These lines close the definition of the plugin's `catalysts` command, whose argument hint gives 'next 2 weeks' as a sample value for the optional timeframe.